An engineer building a translation service on Google Cloud's Agent Platform has created a storage bucket and an encryption key. She needs to tell Anthropic to use them for stored copies of her Claude traffic, and she has been searching Agent Platform's own API for the call without success.

She is looking in the wrong place. For Enterprise Frontier Safeguards (EFS), a beta feature, the tool is the data controls API, which is also in beta. It sets a project's Cloud Storage buckets and, optionally, its Cloud KMS keys. The call goes to the Claude API, not to Agent Platform, even though the buckets and keys live in Google Cloud.

Calling it has prerequisites, including Anthropic's approval to set keys and buckets. The setup guide from the Anthropic account team gives the full steps for her project.